**Which tools count as "send tools" in Claude Desktop's local Microsoft 365 connector? Just the email ones, I assume?**

Email accounts for only three of the eight. The send tools of the local Microsoft 365 connector are:

- **Mail:** `outlook_send_mail`, `outlook_send_draft`, and `outlook_forward_mail`
- **Calendar:** `outlook_create_event` and `outlook_update_event`
- **Teams:** `teams_send_chat_message`, `teams_send_channel_message`, and `teams_reply_channel_message`

The grouping matters for approvals. By default, Claude asks the user before each call to a send tool, and the prompt doesn't offer an approval that lasts beyond one call. In Claude Desktop 18.57950.1 or later, a `toolPolicy` `allow` for `"*"` or a wildcard such as `outlook_*` resolves to `ask` for these eight tools.